An empty constructor call leaves the Claude API client in Python SDK v2 or TypeScript SDK v1 to find its own credential, and it stops at the first hit. It tries `ANTHROPIC_API_KEY`, then `ANTHROPIC_AUTH_TOKEN`, then the profile named by `ANTHROPIC_PROFILE`, then the workload identity federation variables. The last resort is the active on-disk profile, named in the `active_config` file or else `default`. None of this runs when code supplies a credential. This ranking is the credential precedence order.